`WORKSHOP_KEY` is a recommended environment variable of the Agent Battle event server, the process that runs the leaderboard and bot relay for the Minecraft workshop demo in anthropics/cwc-workshops. It holds the shared secret that participants' bots use to POST scores and to register with the relay. Participants receive the same value under another name, `LEADERBOARD_KEY`, in the repo's `.env.event` file. When `WORKSHOP_KEY` is left unset, access is open.